Three symptoms mark a Claude Code installation as externally managed: a report from `/doctor`, a file that auto-update won't touch, and old versions that are no longer cleaned up. They arise when a launcher has been put in place of the installer's symlink, and cleanup resumes only after the installer controls the path again. Adding `CLAUDE_CODE_PROCESS_WRAPPER` on top causes a further problem, because the first wrapped session then brings up the background service through two launchers simultaneously. The change that introduces the variable should therefore also put back the original `~/.local/bin/claude` symlink.